**Agent Identity and Enterprise-Ready Security in MCP**

Agent Identity and Enterprise-Ready Security is the area of the Model Context Protocol (MCP) roadmap, as updated 2026-11-16, that seeks a standardized way for MCP servers to handle agent identities by adopting existing standards. It responds to a gap: MCP authorization assumes a person with a browser at consent time, while the caller is increasingly an agent. That agent may be a cloud workload with its own identity, may act for a user who isn't present, or may spawn sub-agents that should get narrower authority than their parent. Existing servers lean on pasted API keys and long-lived refresh tokens. The goal is a plan and may change.